**Q: I heard Anthropic puts a footer on its analytics agent's answers to make them more accurate. Is that what it's for?**

No, accuracy isn't its job. Anthropic's data team, describing its Claude-based internal analytics agent in June 2026, says the provenance footer doesn't make the answer more correct. Its purpose is to help the person reading the response judge how much they can trust it. Every response carries the footer, and it states three things: which source tier the answer came from (semantic layer › curated reference › raw table), how fresh the underlying data is, and who owns the model. The semantic layer, listed first, is the governed default path for data questions, with joins, grain and filters baked in.